**I need exact model IDs for an allowlist: which ones accept Resumable Messages? Is `claude-opus-4-8` too old?**

`claude-opus-4-8` is supported. Resumable Messages, the Claude API beta for continuing a stopped turn with a resumption token (header `resumption-2026-10-08`), covers 14 models:

- **Opus:** `claude-opus-5-6`, `claude-opus-5-5`, `claude-opus-5`, `claude-opus-4-8`
- **Sonnet:** `claude-sonnet-5-6`, `claude-sonnet-5-5`, `claude-sonnet-5`
- **Haiku:** `claude-haiku-5-5`
- **Fable:** `claude-fable-5-2`, `claude-fable-5-1`, `claude-fable-5`
- **Mythos:** `claude-mythos-5-2`, `claude-mythos-5-1`, `claude-mythos-5`

Being on this list doesn't guarantee a token on every stop. A compaction request, for example, never gets one, and a short response might not either.